**Whether members review Claude Tag results before posting**

*When Claude runs a Claude Tag task using someone's personal connectors, does that person get to check the result before it's posted? Is that recorded anywhere?*

It depends on a policy that appears as `delegation_result_policy` on the `ccr_agent_created` activity, which the Claude API's compliance feed (`GET /v1/compliance/activities`) records when a Claude Code agent is created. The policy says whether members review results before Claude posts them, for Claude Tag tasks that use a member's personal connectors. Its values are:

- "choice": each member chooses.
- "review": members review every result.
- "direct": reviewing every result is not offered.

The policy takes effect only on the Enterprise plan. The field is omitted when the agent has no value of its own.